**Q: Agent Skills vs. MCP servers: context cost and trade-offs?**

Anthropic's comparison of ways to extend an agent sets them side by side.

Agent Skills provide procedural knowledge and scripts. They load on demand and cost about 100 tokens per skill until one is triggered. Their trade-off is that a skill depends on a well-written description in order to trigger.

MCP servers provide connections to external tools and data. They load when the agent calls them, and their context cost varies, so Anthropic gives no single figure for it. Their trade-off is that they provide access, not know-how: the connection reaches the tool or data, while the knowledge of how to use it well has to come from elsewhere, such as a skill.